**Besides pasting a key into a config file, how else can code prove who it is to the Claude API? How many methods are there?**

Four, counting the key itself. Claude Platform lets you compare CLI sign-in, Workload Identity Federation, App Attest, and API keys when deciding how a developer or application authenticates to the Claude API.

App Attest has a narrow scope. It serves iOS and macOS apps that call `api.anthropic.com` directly from the device, using Apple's App Attest service to prove that each installation is a genuine, unmodified build. Apps use it through the Claude for Foundation Models Swift package, which is in beta and requires the OS 27 betas. One project can use two methods: the Simulator cannot perform App Attest, so you authenticate with an API key while developing there.